Before calling Claude Models on Google Cloud (Anthropic managed) from the `ant` CLI, leave competing settings unset. Anthropic's federation variables, a configuration profile, an authentication token or an API key can each outrank the Google Cloud settings. An API key and the `ant auth login` sign-in are not the authentication method on this platform. The CLI relies instead on Google Application Default Credentials.